**Q: I assume the fsi-strip-profile skill uses a dedicated horizontal chart type for its revenue-by-region chart. Is that right?**

No. In the PptxGenJS example from the fsi-strip-profile skill (investment-banking plugin, Anthropic's anthropics/financial-services repository), the type is `pptx.charts.BAR`, and the option `barDir: 'bar'` makes it horizontal. Two more options handle the numbers: `showValue: true` displays values on the bars, and `dataLabelFormatCode: '$#,##0.0B'` sets their format. This shortened version keeps the example's sample data, titled "Revenue by Geography":

```javascript
slide.addChart(pptx.charts.BAR, [{
  name: 'FY2024 Revenue by Region',
  labels: ['North America', 'EMEA', 'China', 'APLA'],
  values: [21.4, 13.6, 7.6, 6.7]
}], {
  x: 5.0, y: 4.1, w: 4.5, h: 3.0,
  barDir: 'bar', chartColors: ['FF6B35'], showValue: true,
  dataLabelFormatCode: '$#,##0.0B',
  title: 'Revenue by Geography', titleFontSize: 12, titleBold: true
});
```